**Briefing for admins: rolling out Anthropic's sales plugin**

*Subject:* the sales plugin in Anthropic's knowledge-work-plugins GitHub repository, and the settings that an organization's admin controls.

*What gets connected.* Connectors link the plugin's skills to the team's tools. CRM connectors such as HubSpot, Close and Salesforce cover opportunities, accounts, contacts and record updates. Email and calendar connectors such as Gmail, Google Calendar, Calendly and Microsoft 365 cover customer threads, drafts, meetings and booking. Chat connectors such as Slack and Microsoft Teams bring in team context and let summaries be posted to channels.

*What needs an admin first.* Salesforce and Microsoft 365 (Outlook, Teams, SharePoint) are both included with the plugin. People cannot sign in to either one until the organization's admin has enabled it in Claude. In the case of Salesforce, enabling it includes setting up the organization's Salesforce app.

*Where control sits.* Connector permissions determine what runs. Every tool on a connector can be set to allow, ask or block, and the plugin's README says that the skills never go beyond those settings. Blocking a write tool does not stop a skill. It keeps working and gives the person a checklist to apply by hand.

*Scheduled runs.* Some work can run on a schedule, for example a morning briefing or a weekly deal signals digest. For these, the README's advice is to set send, post and write tools to **ask**, so that nothing goes out or changes unless a person has approved it.